Over 10 billion novel genes, more than a million species, 200+ sampling expeditions and 30+ countries: these are the numbers Basecamp Research gives for the collection it calls "the world's largest biological dataset". That dataset is named BaseData, and it serves as the training data for the model Basecamp Research presents as its frontier biological foundation model. The model is EDEN, which the EDEN by Basecamp Research connector makes available to Claude for research use only.